Each month, Gabriel builds a spending report for his engineering director, who keeps asking which plugins and subagents account for the team's Claude Code token use. Gabriel collects Claude Code's OpenTelemetry (OTel) metrics and wanted actual names on them. Claude Code 2.1.273, released September 15, 2026, changed the `OTEL_LOG_TOOL_DETAILS=1` setting so that it also included the real agent, skill, plugin and MCP server names on cost and token metrics. To get those names, Gabriel set the variable in the environment where Claude Code ran:

```bash
export OTEL_LOG_TOOL_DETAILS=1
```

On 2.1.273 with that value set, the cost and token metrics carried the names his report needed.